Grace staffs an agency help desk and gets the same ticket from three developers in one morning: conversations with Claude work fine in the desktop app, but the coding area shows **This version of Claude Desktop is too old for the Code tab**.

The message traces to release 2026.11.17.1 of Claude for Government. A breaking change in that release made the Code tab in Claude Desktop require version 3.1623.4 or later. Members on an older version see the message until they update the app.

Chat and Cowork aren't affected, which is why the rest of the app kept working for these developers. Grace's fix is to get Claude Desktop on their computers updated to 3.1623.4 or later.